**Q: Why do `TRACE` requests never reach my srt filter callback?**

While `network.filterRequest` is set, the Anthropic Sandbox Runtime (srt) answers `TRACE` and `TRACK` requests with 405 before the callback is asked. This holds on plain HTTP and inside a TLS-terminated tunnel, and the refusals are recorded as violations. The reason is that an allow decision can set headers on a request, and the response to these methods would echo such a header back to the sandboxed client.

`TRACK` can look different depending on the runtime. Node's and Bun 1.4's HTTP parsers already answer it with 400 before the proxy sees it, and under Bun 1.3 the connection is closed without an answer.